Data handling policies are the basis on which Claude Academy's AI Fluency for Small Businesses course teaches owners to evaluate AI tools. The reason is that AI introduces new privacy considerations: some tools use your inputs to train future models. The course's lesson on using data with AI sets two goals around this, which are to articulate privacy concerns while assessing tools by those policies, and to practice data hygiene with sensitive business information.